# Tutorial: a repository-conventions Skill in two parts

This tutorial drafts an Agent Skill, a `SKILL.md` file that Claude follows, for a codebase with a commit style and an internal API that moved from v1 to v2. The host `api.example.com` stands in for the real one.

## Part 1: teach the commit style by example

Commit quality depends on seeing samples, so provide input/output pairs just as you would in an ordinary prompt. Pairs show the desired style and amount of detail more clearly than a description can alone.

````markdown
**Example 1:**
Input: Added user authentication with JWT tokens
Output:
```
feat(auth): implement JWT-based authentication

Add login endpoint and token validation middleware
```

**Example 2:**
Input: Fixed bug where dates displayed incorrectly in reports
Output:
```
fix(reports): correct date formatting in timezone conversion

Use UTC timestamps consistently across report generation
```
````

Add a third pair, such as "Updated dependencies and refactored error handling" mapped to `chore: update dependencies and refactor error handling`. Then state the rule: type(scope): brief description, then detailed explanation.

## Part 2: describe the API without a calendar

Avoid telling Claude to use the old API before August 2025 and the new one afterward, because date-dependent instructions become wrong. State what applies now, and move the deprecated version lower:

```markdown
## Current method

Use the v2 API endpoint: `api.example.com/v2/messages`

## Old patterns

<details>
<summary>Legacy v1 API (deprecated 2025-08)</summary>

The v1 API used: `api.example.com/v1/messages`

This endpoint is no longer supported.
</details>
```

The `<details>` block records v1 as historical context, while the main text carries only v2.